**Which memory files an added directory contributes**

A directory passed to Claude Code with `--add-dir` can supply four kinds of instruction files: its `CLAUDE.md`, its `.claude/CLAUDE.md`, its `CLAUDE.local.md`, and its `.claude/rules/*.md` files. Rules carrying a `paths` field are left out of that set. Leaving `local` out of `--setting-sources` also drops the directory's `CLAUDE.local.md`. None of this loading happens by default, and it is switched on by setting the environment variable `CLAUDE_CODE_ADDITIONAL_DIRECTORIES_CLAUDE_MD`.